`web_search_tool_result` is the block type that carries results when Claude's web search tool runs in a streamed Messages API turn. It arrives as the `content_block` of a `content_block_start` event. Its `tool_use_id` identifies the search call it answers, and its `content` lists `web_search_result` items with fields such as `title` and `url`.

```sse
event: content_block_start
data: {"type": "content_block_start", "index": 2, "content_block": {"type": "web_search_tool_result", "tool_use_id": "srvtoolu_xyz789", "content": [{"type": "web_search_result", "title": "Quantum Computing Breakthroughs in 2025", "url": "https://example.com"}]}}
```

Claude's response with citations comes after this event.